A release engineer named Tunde wants to run Claude Code from a nightly script, with nobody around to approve the project's npm commands. He already has a working rule in his settings and assumes the command line needs a different syntax.

The `--allowedTools` CLI flag is how to pre-approve tools in a script, and it takes the rule he already wrote. Claude Code permission rules have the form `ToolName(specifier)`, where the specifier depends on the tool:

```text
Bash(npm run *)
```

That one format is accepted in all of these places:

- `permissions.allow` and `permissions.deny` in settings
- the `/permissions` interface
- the `--allowedTools` and `--disallowedTools` CLI flags
- the Agent SDK's `allowedTools` and `disallowedTools` options
- a skill's `allowed-tools` frontmatter

If Tunde later rebuilds the job on the Agent SDK, the same string goes into the `allowedTools` option.